**I like clean pages with plenty of white space, so I planned one chart per page for the financials. Does that fit the initiating-coverage skill's template?**

It doesn't. The report template of the initiating-coverage skill, in the equity-research plugin of Anthropic's anthropics/financial-services repository, gives the Financial Analysis & Performance section (pages 21-24) a layout principle saying it "should be VERY DENSE with 5-7 charts interspersed with financial tables." Each page is meant to hold multiple elements, specifically a table plus 1-2 charts. A page carrying a single chart and nothing else falls short of that principle.